**"Turn on EFS": what the stage requires and contains**

"Turn on EFS" is the setup stage that activates Enterprise Frontier Safeguards (EFS, in beta, which Google Cloud calls Preview) for a platform, meaning a company that serves Claude to its own customers from a Google Cloud project. The stage has a precondition: every bucket and key saved through Anthropic's data controls API must show the status `active`. It then has two parts, in order. The platform first checks Google's data retention and data sharing settings, which must be off for Claude models in every linked project. After that, it enrolls the project that calls Claude.